**Getting an `unexpected tool_use_id` error when I resend a conversation. The previous run crashed because a quick lookup tool threw. Connected?**

It can be. When a tool error ends an async tool loop on the Claude Messages API, the program loses Claude's response and any late results (final results of background calls) that it was about to send. The calls that those results belong to stay `running`, and sending the conversation again can return the `unexpected tool_use_id` error.

When a quick tool fails or a slow tool can't start, answer that call with a `failed` result and keep looping. In Python:

```python
first_results.append(
    {
        "type": "tool_result",
        "tool_use_id": call.id,
        "content": f"{call.name}: {error}",
        "status": "failed",
    }
)
```

`error` is the exception that you caught, and `first_results` holds the answers to this response's calls.